**Recognizing a billing cut on `/v1/chat/completions`**

Three signals appear together when a streamed `/v1/chat/completions` reply, billed to a customer through Claude Platform OAuth linked billing (beta), is cut partway. The response keeps HTTP `200`, because that status went out before the cut. The last `data:` line holds an OpenAI error object whose `error.code` reads `billing_error`. The `[DONE]` line never follows, so a client that waits for it won't see one. This pattern is the chat completions form of the Claude API error `linked_organization_billing_unavailable`.